Owen, a freelance bookkeeper, is moving from another AI service to Claude. Some of what the old assistant knows about him is material he would rather leave behind, and he would also like a saved copy of whatever he does bring over.

Claude's memory import starts with a recommended export prompt, which he runs in his current service to list its stored memories about him. That prompt doesn't have to be used word for word. Owen can customize it to exclude any sensitive information, so those entries are left out before anything is imported into Claude.

For the saved copy, he can ask the current service to export his memory as a Markdown file and keep it for his records. That works only if the service supports generating files. He then pastes the exported text into Claude's import flow, on the web or Claude Desktop, and clicks "Add to memory."